Connectors backed by a Claude Enterprise MCP tunnel point to your own MCP servers, which the tunnel stack's proxy reaches. A server qualifies for this only when three things hold. Its transport is Streamable HTTP, it requires OAuth, and it fits the limits for MCP servers. All three are prerequisites, so a server that meets two of them can't yet be placed behind the tunnel and added as a connector.